# Troubleshooting: an MCP server or `.env` file doesn't match the worktree in Claude Desktop

**Applies to:** Code tab sessions in Claude Desktop with **Worktree** turned on, where the session runs in a Git worktree (an isolated copy of the repository) separate from the main checkout.

## Symptom 1: a stdio MCP server starts in the main checkout

MCP servers connect Claude to external tools. With **Worktree** on, the stdio servers that come from `.mcp.json`, `~/.claude.json`, and plugins start in the main checkout, even though the session runs in the worktree. This is expected behavior. Some sessions are exceptions and start their servers in the worktree; an SSH session opened on a subfolder of the repository is one example.

**Diagnose:** check the server's `CLAUDE_PROJECT_DIR` variable. For each server, it points at the folder that server started in, so it tells you whether you got the main checkout or the worktree.

**Fix:** when the servers need to run in a worktree, start the Claude Code session from your terminal instead of using the Desktop option:

```bash
claude --worktree
```

## Symptom 2: `.env` is missing from a new worktree

Files that Git ignores, such as `.env`, need a separate step to be included in new worktrees.

**Fix:** add a file named `.worktreeinclude` to the project root. That file is the mechanism for bringing gitignored files into worktrees created for new sessions.

The two symptoms are independent. `.worktreeinclude` concerns which ignored files a new worktree includes, while `claude --worktree` is the way to have the stdio servers run in a worktree.